**Q: What is the IB/M&A version of the S&P Global tear sheet meant for?**

It is a company profile for transaction context: a potential target, a potential acquirer, or a company going into a pitchbook. The template is the Investment Banking / M&A reference (`references/ib-ma.md`) of the tear-sheet skill in S&P Global's partner-built plugin, in the GitHub repository anthropics/financial-services. It puts the weight on strategic positioning, segment detail, business relationships and M&A activity. Valuation is framed in transaction multiples rather than as an investment thesis. The default length is 1-2 pages, because, as the skill notes, investment banking company profiles routinely spill onto a second page, especially when segment and M&A data is rich.